**How does the Zoom plugin's Windows Video SDK guide get a converted RGB frame onto the screen?**

The guide, part of the partner-built Zoom plugin in Anthropic's knowledge-work-plugins repository, uses GDI inside a function named `RenderToWindow`. It obtains a device context with `GetDC`, describes the pixels in a `BITMAPINFO`, reads the window size with `GetClientRect`, stretches the whole frame across the client rectangle with `StretchDIBits`, and finishes with `ReleaseDC`.

```cpp
void RenderToWindow(unsigned char* rgbBuffer, int width, int height, HWND hwnd) {
    HDC hdc = GetDC(hwnd);
    
    BITMAPINFO bmi = {};
    bmi.bmiHeader.biSize = sizeof(BITMAPINFOHEADER);
    bmi.bmiHeader.biWidth = width;
    bmi.bmiHeader.biHeight = -height;  // Negative for top-down
    bmi.bmiHeader.biPlanes = 1;
    bmi.bmiHeader.biBitCount = 24;
    bmi.bmiHeader.biCompression = BI_RGB;
    
    RECT rect;
    GetClientRect(hwnd, &rect);
    
    StretchDIBits(hdc,
        0, 0, rect.right, rect.bottom,  // Destination
        0, 0, width, height,             // Source
        rgbBuffer, &bmi,
        DIB_RGB_COLORS, SRCCOPY);
    
    ReleaseDC(hwnd, hdc);
}
```